**Can the files beta be set once on the SDK client?**

Setting it once on the client isn't the way to do it for a self-hosted Claude Managed Agents server. Each SDK call passes the beta for the preview Files API itself, which in Python means the `betas` argument. The Managed Agents beta is different, since the SDK's session calls include it automatically. From cURL, the value goes in a request header, on requests to your own server and never to the hosted service, which refuses it:

```
anthropic-beta: self-hosted-files-2026-12-09
```